Starting a project, doc, deck or design in Claude's new look takes a hover and a click. Move the pointer over "New chat" in the sidebar, then click the arrow, or "Create" if that label appears. Anyone looking for templates can use that arrow or go to Library and choose New. For an ordinary conversation, "New chat" itself is the item to use. The new look is a beta layout for Claude on the web and Claude Desktop, arriving gradually on Free, Pro, Max and Ultra.